**How the SDKs package Google Cloud support**

Anthropic's SDKs deliver their beta clients for Claude Models on Google Cloud (Anthropic managed), the Anthropic-operated Claude API reached through a Google Cloud project, in several different ways. Setting Go aside, they fall into four patterns.

*An option on the main package.* Python uses the `google_cloud` extra, and Rust uses the `google-cloud` feature. The spelling differs: an underscore in Python, a hyphen in Rust.

```
pip install -U "anthropic[google_cloud]"
cargo add anthropic --features google-cloud
```

Python code then writes `from anthropic import AnthropicGoogleCloud` and `AnthropicGoogleCloud()`. Rust writes `anthropic::platforms::google_cloud::Client::from_env()?`.

*A dedicated package.* TypeScript and C# each have one.

```
npm install @anthropic-ai/google-cloud-sdk
dotnet add package Anthropic.GoogleCloud
```

TypeScript imports with `import { AnthropicGoogleCloud } from "@anthropic-ai/google-cloud-sdk"` and calls `new AnthropicGoogleCloud()`. C# declares `using Anthropic.GoogleCloud;` and calls `new AnthropicGoogleCloudClient()`.

*The SDK beside a Google auth library.* PHP and Ruby pair the two in one command.

```
composer require anthropic-ai/sdk google/auth
gem install anthropic googleauth
```

PHP's client is `new Client()` after `use Anthropic\GoogleCloud\Client;`, and Ruby's is `Anthropic::GoogleCloudClient.new`.

*A backend artifact.* Java adds `com.anthropic:anthropic-java-google-cloud` to `com.anthropic:anthropic-java`, both at the same latest version. The client comes from `AnthropicOkHttpClient.builder().backend(GoogleCloudBackend.fromEnv()).build()`, where `GoogleCloudBackend` lives in `com.anthropic.googlecloud.backends`.

Whichever pattern applies, the constructed client is called as `Anthropic()` would be, for example `client.messages.create(...)` or `client.beta.sessions.*`, within the platform's feature limits.